Four choices go to the lawyer when a legal research tool turns up few or no results during subpoena triage. The query can be broadened, another research tool can be tried, the web can be searched, or the research can stop. Web results carry the tag `[web search — verify]` and need checking against a primary source before anyone relies on them. Claude first states how many results the tool returned. This procedure is set by `/subpoena-triage`, a skill in the litigation-legal plugin of Anthropic's claude-for-legal repository.